An IT administrator routes the company's Claude Code traffic through an internal proxy for model requests. The onboarding guide tells engineers to export the proxy address in their shell profile. Interactive use works, but some tasks left running unattended don't seem to use the proxy.

The proxy is an LLM gateway, and the unattended tasks are background sessions, which run without a terminal and are managed in agent view (`claude agents`, a research preview). For these sessions, the gateway variables belong in a settings file's `env` block rather than in shell exports. Background sessions then read them with the rest of their settings.

The administrator rewrites the guide so that variables such as `ANTHROPIC_BASE_URL` go into the `env` block. A gateway address exported only in a shell reaches a background session only under limited conditions, including that the supervisor was started from a shell exporting the same gateway.